**I've got the Zoom Meeting SDK Web running in Component View and wrote `client.on('onUserJoin', ...)`, but nothing ever happens when people join. What am I missing?**

Component View uses its own set of event names with `client.on()`, and callbacks registered under names like `'onUserJoin'` never trigger. The troubleshooting guide in the partner-built Zoom plugin (anthropics/knowledge-work-plugins) gives the mapping: use `'user-added'` rather than `'onUserJoin'`, `'user-removed'` rather than `'onUserLeave'`, and `'connection-change'` rather than `'onMeetingStatus'`. In your case, replace the event string with `'user-added'`.

```javascript
client.on('connection-change', callback);  // Not 'onMeetingStatus'
client.on('user-added', callback);          // Not 'onUserJoin'
client.on('user-removed', callback);        // Not 'onUserLeave'
```